**What does Mutiny actually do, and where does Claude come in?**

Mutiny is a North American software startup whose product helps go-to-market (GTM) teams produce the customer-facing materials they use to generate pipeline and close deals. Those materials include personalized pitch decks, deal rooms and business cases, all generated in the customer's own brand. A sales rep who needs one of these doesn't wait on the marketing or design team. The rep describes the asset, and Mutiny's AI agents build it. Those agents are built on Anthropic's Claude Platform, which is the product Anthropic lists in its Mutiny customer case study.